**New to Claude Desktop's Code tab. How do I open the terminal or the plan? A coworker has a Terminal button and I don't.**

The buttons vary, so hover over the icons at the top of the session to read their names. If you have **Show side panel** or **Hide side panel**, reveal the panel and choose a pane from its list or **+** menu. If you have **Terminal**, **Changes** (the diff view), **Browser**, and **Files** buttons, click one; a missing one is under **View options** or **More > View options** in the **⋯** menu after the session title.

**Plan** and **Background tasks** open from the side panel or those same View options menus, once the session has content for them. Panes require v1.2581.0 or later.